`/v1/organizations/plugins` serves two operations in the Plugins API, chosen by HTTP method. `GET` returns the plugins in the organization and requires the `read:plugins` scope. `POST` creates an organization-owned plugin and requires the `write:plugins` scope. Both calls need an Enterprise Admin API key. The API is offered to Claude Enterprise organizations only, which excludes Claude Platform (Claude Console) organizations and organizations with HIPAA readiness enabled.